Priya leads a backend group and has three sets of instructions that people keep pasting into Claude Code: her own commit-message habits, a release checklist for one repository, and a review procedure for the whole department. She wants each one to reach the right people and no further.

Each can become a Claude Code skill, a folder holding a `SKILL.md` file whose instructions Claude uses when relevant or when someone types `/skill-name`. The place where a skill is saved determines which sessions load it. Her own habits belong under her home directory, in `~/.claude/skills/`, so they follow her into every project on that machine. The release checklist goes in the repository's `.claude/skills/` and gets committed, so everyone working there receives it. The department procedure is distributed through a plugin or through managed settings, the two routes for reaching a whole team.